**Listing MCP tools to verify deny rules**

Asking Claude to list its MCP tools is the check for deny rules in a Claude Code self-hosted environment, the public beta on Team and Enterprise plans that runs cloud sessions on your own runners. Start a session on the environment, make the request, and read the answer. Claude Code takes a denied tool out of Claude's context, so the list omits it. After you deny `add_repo` under all three names of the Claude Code Remote server, for example, that tool should be absent from the reply.